Before a migration began, Ravi's team agreed on one model for writing translations and another for checking them. Ravi, who handles the budget, wants that agreement to hold once many agents are running.

The Claude Code Migration Kit covers this in `prompts/04-translation-kickoff.md`, which tells Claude to set the model explicitly on every agent call. The assignments are:

- Implementers, which translate files, run on `[implementer model]`.
- Reviewers run on `[reviewer model]`.
- Fixers, which apply confirmed findings, run on `[implementer model]` unless the Model plan says otherwise.

The two bracketed placeholders are filled in from the Model plan signed off at the feasibility gate. An agent call that inherits the session's default model counts as a deviation, and the prompt requires Claude to log it. Ravi can therefore expect any such departure from the agreed plan to be recorded.